A script that reads queue statistics and stops sessions with your organization API key gets rejected when it tries to list work items with that key. In self-hosted Claude Managed Agents (beta), statistics and stop accept either key, while List Work Items needs the environment key in `Authorization: Bearer $ANTHROPIC_ENVIRONMENT_KEY`. Keep the organization API key for statistics and stop, and run those calls outside the worker host, since agent tool calls are exposed to an organization-scoped credential wherever a worker host has `ANTHROPIC_API_KEY` set.